The proposal workflow in Claude for small business, which Anthropic presents under the heading "Win the work," starts from a voice memo and photos taken on a site visit. The owner sends those to Claude and gets back a proposal in the owner's own format. Pricing is drawn from the last three deals. The proposal is ready for signature once the owner approves it.